Ravi, who leads a small team building a student portal, has an open pull request for login changes on the branch `feature-auth`. He also has doubts about one commit, `abc1234`. He wants each checked for vulnerabilities without scanning the whole project.

The Claude Security plugin for Claude Code can scan one of his open pull requests or a single commit, provided he checks it out from his shell first. These change scans need Git.

For the pull request, he checks out its branch in the shell:

```bash
git checkout feature-auth
```

Then he asks at the Claude Code prompt:

```text
/claude-security scan my branch
```

For the single commit, the shell step is:

```bash
git checkout abc1234
```

and the request names the commit:

```text
/claude-security scan commit abc1234
```